# Questions and answers: overlap and quiet rules in TRES Finance rollup review

*These answers describe the `tres-rollup-review` skill in the TRES Finance plugin for Claude Code, which measures the sub-transactions a rollup rule claims and flags problems.*

**What does the skill count as overlap?**
Its Check 2 compares the rule under review with other Active or Pending rules and with other candidate rules. Overlap is possible when both share the same `internalAccountId`, `assetId`, `platform` and `balanceFactor`, their dates intersect, and their filters are not disjoint.

**Does overlap stop a rule from being created?**
It does not. Check 2 is informational, and the skill tells Claude never to drop a rule or force a split on account of overlap alone.

**Why is that safe?**
Rules are processed by the TRES Finance engine one by one, ordered by id (the primary key). When a sub-transaction satisfies more than one rule, the same rule claims it consistently.

**What does the user see?**
A note naming the other rule and its id, with up to 3 example transaction hashes, so the user is aware of the shared ground.

**Is an existing rule with few current matches a failure?**
Not on that evidence. The skill treats an existing rule as ineffective only when two conditions hold together: it has produced almost no rollups, and it matches almost nothing now.

**What if the rule's filter has gone out of date?**
A `methodId` that no longer matches new transactions is the skill's example of a stale filter. Claude is directed to describe the staleness and give the number of rollups produced next to the number of sub-transactions currently matched, rather than label the rule "useless".